# Worked example: answering "What's on this weekend?" for a user in New York

An events app passes users' questions to `claude-opus-5-6` through the Claude Messages API in Python. The question names no city, so the app adds basic web search to `tools` and supplies the place through `user_location`, the parameter that localizes search results.

```python
import anthropic

client = anthropic.Anthropic()

response = client.messages.create(
    model="claude-opus-5-6",
    max_tokens=4096,
    messages=[{"role": "user", "content": "What outdoor concerts are on this weekend?"}],
    tools=[
        {
            "type": "web_search_20250305",
            "name": "web_search",
            "max_uses": 5,
            "user_location": {
                "type": "approximate",
                "city": "New York",
                "region": "New York",
                "country": "US",
                "timezone": "America/New_York",
            },
        }
    ],
)
print(response)
```

**Filling in the location.** `type` has to be `approximate`. Of the four descriptive fields, `city`, `region` (a region or state), `country` and `timezone`, at least one must be given. For a user whose profile stores only a time zone, `{"type": "approximate", "timezone": "America/New_York"}` is enough. An object with `type` alone does not meet the rule.

**Formatting two strict fields.** The profile says "United States", which the app converts to `US`, because `country` takes a two-letter ISO 3166-1 alpha-2 code and an unsupported code is rejected with a 400 error. `timezone` holds an IANA time zone ID.

**Choosing the cap.** `max_uses` limits searches within one turn. A single-fact query typically takes 1–3 searches, and failed searches are counted too, so 5 leaves room for a lookup such as a start time. If the app later compares venues across several cities, the number needs another look: comparative or multientity research can use 10 searches or more.